**Q: We settled on App Attest for our iOS release and now we're comparing Claude models on quality. Does the auth choice touch model selection at all?**

It does, through data retention. For an app that ships Claude for Foundation Models (the beta Swift package for Apple's Foundation Models framework) with App Attest, data retention is a consideration tied to the model. Look at Anthropic's guidance on models and data retention before you commit to one, so the check comes ahead of picking the `ClaudeModel` constant you pass as `name:` to `ClaudeLanguageModel`. App Attest is the option for shipping without a back end, and the other shipping option is a proxy on your own back end. App Attest also doesn't work in the Simulator.